Can a job-interview simulator on Claude Sonnet 5 switch from the behavioral round to the technical round without paying to reprocess the transcript? Its developer has heard that new instructions can be appended to the conversation as a `{"role": "system"}` message, leaving the prompt cache intact.

That technique, the mid-conversation system message, is not available on Claude Sonnet 5. For this model, and any other that lacks support, the Claude Messages API leaves two choices. One is to migrate to a model that supports mid-conversation system messages. The other is to edit the system prompt or tools directly and accept the invalidation.

The cache follows the order `tools`, `system`, `messages`, and an edit invalidates its own level and all later ones. Rewriting the interviewer's system prompt drops the system and message caches, while changing tool definitions drops all three.